**Console app: print each bit of the answer, then its references**

*First week with the Claude API and .NET. My request has citations enabled on a plain text document. How should the output loop be laid out?*

Use two nested loops. The outer one walks `response.Content`, skips anything that isn't a text block with `TryPickText`, and prints the text. The inner one walks that block's citations:

```csharp
foreach (var block in response.Content)
{
    if (!block.TryPickText(out var text)) continue;
    Console.WriteLine(text.Text);

    foreach (var citation in text.Citations ?? [])
    {
        switch (citation.Value)
        {
            case CitationCharLocation c:
                Console.WriteLine($"  cited: {c.CitedText}");
                break;
        }
    }
}
```

Keep the `?? []`. In the C# SDK, `TextBlock.Citations` is null when a block cites nothing, and the fallback gives the inner `foreach` an empty collection in that case. `CitationCharLocation` is the type for plain text documents.